Anthropic's Code Modernization Playbook describes a sequence that teams can follow with Claude Code, an agentic coding tool. They extract institutional knowledge from a legacy codebase, create understandable documentation, and then facilitate migration and Q&A through robust test suites. The playbook says this process prevents the cycle from repeating, so that codebases and the critical systems powered by them can easily migrate to more modern architectures.